**Task budgets that are too tight for the work**

A task budget is the advisory token count that Claude sees for an agentic loop in the Claude Messages API (beta, `task-budgets-2026-03-13`). When the count is clearly insufficient, a supported model such as Claude Opus 5.6 might avoid starting work it cannot complete. It might decline the task, scope it down aggressively, or stop early and return a partial result. The setting below, applied to a multihour agentic coding task, is an example of the problem:

```json
{"task_budget": {"type": "tokens", "total": 20000}}
```

If such refusals or early stops show up after the budget was added, increase it before debugging any other parameter.